Task 5 (Report Assembly) of the initiating-coverage skill in `anthropics/financial-services` extracts the charts from the zip file produced by Task 4 (Chart Generation) and embeds all 25-35 of them in the final DOCX report. The report requires visual density of about one chart per 200-300 words. Each chart therefore has a purpose, either supporting a specific analytical section or contributing to visual storytelling and page density.